**What does `allow_mcp_servers` do? Found it in our environment config with no comment.**

It controls one check in Claude Managed Agents (beta). Under `limited` networking, session creation normally compares the host of each MCP (Model Context Protocol) server that the agent declares with the environment's `allowed_hosts` list, and returns a 400 error for any host not listed. With `allow_mcp_servers` set to `true` in the environment's networking, that check is off, and an unlisted MCP host no longer causes the 400.

If you remove the setting, make sure every declared MCP host is in `allowed_hosts` first. Other SDKs name the field differently: `allowMcpServers` in Java, `allowMCPServers` in PHP, `AllowMcpServers` in C#, and `AllowMCPServers` in Go.